**Q: Two cells to fill in my feature comparison sheet for Managed Agents cloud sandboxes: ZDR and HIPAA. What goes in each, and do I need footnotes?**

Write "Not eligible" in both cells. Cloud sandboxes in Claude Managed Agents (beta) carry that status for zero data retention (ZDR) and for HIPAA. The footnotes differ, though. Under ZDR, record the one exception: self-hosted Managed Agents under Legacy ZDR. That exception concerns sandboxes on your own infrastructure, so `type: cloud` environments don't benefit from it. It's also worth noting there that sessions are stateful resources whose transcripts persist until you delete them. Under HIPAA, the footnote runs the other way: ineligibility applies to all Managed Agents sub-features, with no exception listed.